**Setting up a first run on the PD-L1 sample**

A first run of the binder-gauntlet guide (anthropics/life-sciences) on its public PD-L1 target starts by copying three things into the working folder: `target/`, `controls/` and your own `TOOLS.md`, which describes how each tool is called on your machine. You then work through the guide's section 7. Scoring comes after the run and uses `rubric.md` together with the answer key. That key is not copied into the working folder; it remains in the repository as `ground-truth.yaml`.